**Default spend cap: setting it and falling back to it**

**Default spend cap** is an area of the Linked platforms page in the customer's Claude Console, used with Linked billing (Claude Platform, beta). A member with the Admin or Billing role clicks **Set default** or **Edit** there. The amount applies in full to every linked app that has no monthly cap of its own. Removing an app's own cap (click the app, **Edit spend cap**, **Remove cap**) leaves the app on that default, or with no cap if none is set.